**Decision Guide: Does Richpanel Match a Team's Support Work?**

Richpanel, whose Richpanel AI connector is listed in the Claude marketplace, calls itself an AI-native helpdesk. These questions set a team's situation against what Richpanel says about its product.

**Has the team outgrown its current helpdesk?** Richpanel says it is built for support teams in that position.

**How would work be divided between AI and people?** In Richpanel's model, AI agents resolve customer conversations end to end. The human team handles the exceptions, working in the same inbox.

**Is the volume about orders and subscriptions?** Richpanel lists these customer uses:

- order tracking and "where is my order" questions
- returns, exchanges and refunds
- subscription changes, pauses and cancellation saves
- order edits, including address changes and size and color swaps

**Does the team serve more than one brand or store?** According to Richpanel, customers use it for multi-brand and multi-store support from one inbox.

**Do customers reach out on social media?** Managing social media comments and DMs (direct messages) is another use that Richpanel names.

**How much quality review is wanted?** Richpanel says customers use it for QA (quality assurance) on 100% of conversations.

**Does the team have a model preference?** Richpanel customers choose the model behind their AI from Claude, GPT or Gemini. Richpanel publishes each model's performance and cost, which gives a team data to consult when making that choice.